Two log lines from a solar installer's deployment tool disagree. At 9:00 the quote-builder plugin's new version showed one verdict, and at 9:40 the same version showed another. The tool saves the first answer it gets to a local file and bases every later decision on that saved copy.

That cache works against how Claude Platform's Plugins API should be used. A version's content scan result can differ between reads, and when a later read shows a different result, the later one is the result to act on.

Suppose the first read said `processing` and the second says `completed` with `fail`. Waiting is over, and the developer reads `reason` for the main concern. If a scan that read `errored` later reads `pass`, the error remedy no longer applies. The tool should overwrite its saved value on each read and choose its next step from the newest one.